A seller who wants a targeted account or contact list, and wants the good fits stored in Common Room and placed in a segment, can ask Claude something like "score these domains" or "show me companies hiring [role]". Other matching requests include "qualify this attendee list", "build a prospect list" and "which of these leads fit our ICP", where ICP means who the seller's company sells to. List-building requests like these trigger the skill named `prospect`, which relies on Common Room's Prospector. It ships in the partner-built Common Room plugin in the anthropics/knowledge-work-plugins repository on GitHub, as `partner-built/common-room/skills/prospect/SKILL.md`.